Claude Tag, or @Claude in Slack, brings Claude into Slack threads, where several people can work with it at once. Claude reads the thread, answers with the firm's data, takes on longer tasks, and posts updates in the thread. Anthropic's guide "The AI investment firm" offers two examples: engineers can tag in Claude and the principal engineers involved to triage a break, and an investment team can work through an idea together.